AI Executive Edge, Quantium's generative AI training masterclass for C-suite executives, grew out of a pattern the Australian firm kept seeing, according to its executive Justin Spratt. The organizations moving fastest and getting the most economic value from AI had leaders who used it for their own executive work instead of only sponsoring it for others. Spratt told Anthropic that the sessions move the conversation from "should we invest in AI?" to "where do we deploy this next quarter?"